A `text` block is the element of a Claude Messages API response that holds the words of the answer. It has the form `{"type": "text", "text": "..."}` and lives in the `content` array. Around that array, the top-level object carries `type: "message"`, `role: "assistant"`, the `model` name and an `id` that begins with `msg_`. An excerpt:

```json
{
  "model": "claude-opus-5-6",
  "id": "msg_013mHbppMPd2PrVJzGMZPt2D",
  "type": "message",
  "role": "assistant",
  "content": [{"type": "text", "text": "..."}]
}
```